**Q: My old notes say to enable gateway SSO in Claude Desktop with `inferenceGatewayAuthScheme: "sso"`. Still the way to do it?**

Your notes are out of date: `inferenceGatewayAuthScheme: "sso"` is deprecated. Set `inferenceCredentialKind: "interactive"` instead.

For single sign-on through an identity provider such as Microsoft Entra ID or Okta, supply `inferenceGatewayOidc` alongside it. Without that key, `interactive` selects a different mode where the LLM gateway itself acts as the authorization server.

If you need to know whether devices in your fleet still honor the old setting, Claude Desktop's configuration changelog says which app versions read the deprecated `sso` value.